A family-history assistant on Claude Fable 5.2 holds dozens of transcribed census records in each conversation. Its developer stopped rewriting the top-level `system` field whenever a user changed research focus and now appends the new instruction as a `role: "system"` message in `messages`. Nothing is being read from cache, though.

The requests contain no `cache_control`. Mid-conversation system messages in the Messages API are built to work alongside prompt caching, but they only preserve a cache that already exists. Adding one writes no cache entry, so without caching turned on there are no savings to keep.

Caching can be enabled in either of two ways: set the top-level automatic caching field, or put an explicit breakpoint on a content block, such as the block that holds the records:

```json
{
  "type": "text",
  "text": "Census records: ...",
  "cache_control": { "type": "ephemeral" }
}
```